**Advisor pairing when a Managed Agents agent changes model**

An advisor in Claude Managed Agents (beta) is a second model that an agent consults. The agent's own model and the advisor's model must form a valid pair, and that requirement applies to the state of the agent after an update. When the two don't pair, the API returns a 400 error. A developer who moves an agent to a new Claude model should check whether the current advisor pairs with it. If it doesn't, the advisor's model has to change in the same update that sets the new agent model.